**`differentiation.json` is edited first**

`differentiation.json` is the file from which every document in Anthropic's k12-lesson-differentiation skill is made, both the teacher plan and the three tier documents. The skill gives Claude a direct instruction: "Never re-type lesson content into a document from memory". The rule continues to apply after the first draft, since every later content change goes into `differentiation.json` first (the skill's SKILL.md covers this at 5d).